Employee handbooks from an HR drafting product sometimes run longer than the output allowance set on the request. Claude's stream closes normally, yet the handbook ends in the middle of the leave policy. The developer needs a signal that says whether the rest can still be fetched.

Resumable Messages, a beta feature of the Claude Messages API, has its own step for this case. On a request that enables it, reaching `max_tokens` ends the stream with a stop reason. That reason arrives in the `message_delta` event near the end of the stream, and the same event is the one to inspect for a resumption token. If a token is there, the product can resume the stream and collect the remaining sections.

Two conditions apply. The request must have enabled Resumable Messages, and resuming depends on the token being present in `message_delta`, so the code checks for it first.